**Processor side and controller side in the privacy-legal DPA playbook: a comparison**

The practice profile template used by the `privacy-legal` plugin (Anthropic's `claude-for-legal` repository) notes under "Who we are" whether the company is primarily a controller, a processor or both, alongside company type, data location and the regulatory regimes that apply. Its playbook for data processing agreements (DPAs) is then divided by that same role.

| | Company as processor | Company as controller |
|---|---|---|
| Agreements covered | Customer DPAs | Vendor DPAs |
| First column | Our standard | We require |
| Second column | Fallback | Acceptable |
| Third column | Never | Never accept |

The processor table comes with six named terms. Each has a placeholder example of a "Never" position, which a team replaces with its own.

| Term | Placeholder "Never" example |
|---|---|
| Audit rights | On-site audits without notice |
| Breach notification | Windows tighter than the team can meet |
| Subprocessor changes | Approval required per subprocessor |
| Data location | A hard commitment to a single data center |
| Deletion on termination | Immediate deletion |
| Liability for data | Uncapped liability |

Two further entries complete the playbook. "The one thing" holds the DPA term that is an automatic no, and a separate line records any deltas between the company's DPA template and the positions the team stated.

The fallback column connects to the profile's escalation table. A customer DPA negotiation is handled by the user and goes to the general counsel (GC) when the terms fall outside the playbook's fallbacks.